Lin maintains a chat widget for a travel site and has written fragile text-matching rules to cut long lookup results down to something readable. Letting Claude read the raw output and write the reply is the approach of the Claude Cookbook's Wolfram Alpha LLM API recipe, published April 3, 2024, whose Python SDK code sets the model to `claude-haiku-5-5`.

The application sent the full tool output back in a `tool_result` block, the message part for a tool's return value. In the recipe's example, Claude reduced that long text to a numbered list: India and China at 1.43 billion people each, the United States at 340 million, Indonesia at 278 million and Pakistan at 241 million. A brief summary gave the combined total of about 3.71 billion. Unrelated data in the result, including GDP and employment figures, did not appear in the answer.